"Google managed" in the name Claude Models on Google Cloud (Google managed) points to who runs the service: Google operates it as part of Google Cloud's Agent Platform. It is one of two offerings through which Claude is available on Google Cloud. The first thing needed to use it is a Google Cloud project that can use Agent Platform, and Google Cloud's "Anthropic Claude models on Agent Platform" page gives the setup steps for that project.